**Writing a parser for the reply to a Claude batch cancellation. Which fields should it expect, and can any be null?**

A sample reply from the Message Batches API cancel endpoint has nine top-level fields:

```json
{
  "id": "msgbatch_013Zva2CMHLNnXjNJJKqJ2EF",
  "type": "message_batch",
  "processing_status": "canceling",
  "request_counts": {
    "processing": 2,
    "succeeded": 0,
    "errored": 0,
    "canceled": 0,
    "expired": 0
  },
  "ended_at": null,
  "created_at": "2024-09-24T18:37:24.100435Z",
  "expires_at": "2024-09-25T18:37:24.100435Z",
  "cancel_initiated_at": "2024-09-24T18:39:03.114875Z",
  "results_url": null
}
```

Your parser must accept `null` for `ended_at` and `results_url`, which are both empty here while the batch is still `canceling`. By contrast, `cancel_initiated_at` carries a timestamp, alongside `created_at` and `expires_at`. The `type` is `"message_batch"`.